Numbers Game – Square, a Claude marketplace plugin for accounting firms, puts a confirmation step in front of changes inside Square. Creating a customer or an invoice, cancelling an invoice, and starting, changing or cancelling a subscription are always shown as a preview first, and they happen only after the user confirms. Two cases are barred from changes altogether: a firm viewer cannot change anything, and neither can a company set to read-only.